# Pairing session: sorting five registration errors

Mira and Tomas are scripting Google Cloud bucket registration for customer-owned storage, a feature of Enterprise Frontier Safeguards (beta). Registration through the Admin API creates an External Storage, Anthropic's record of the bucket.

**Tomas:** My first try sent a multi-region location. Where do I see what went wrong?

**Mira:** Read `error.details.error_code`. For `unsupported_region`, the fix is ours. Only single regions work, so send `us-east5` or another one from the **Connect storage** list in the Claude Console.

**Tomas:** Which others can we handle alone?

**Mira:** `storage_already_registered`. We list records with `GET /v1/organizations/external_storage` and reuse the `id` of the one for this bucket.

**Tomas:** And the remaining three?

**Mira:** They concern the organization. `grant_required` says Anthropic hasn't approved us to use customer-owned storage. `organization_not_eligible` says Anthropic doesn't offer it to us, and the `message` either gives the reason or sends us to the account team. `provider_not_allowed` is narrower: Google Cloud Storage isn't available as customer-owned storage for our organization, and we contact the account team.

**Tomas:** I was going to call the bucket `acme-google-retention`.

**Mira:** That contains `google`, which is ruled out, as is starting with `goog`. Stay within 3 to 63 lowercase letters, digits and hyphens, begin and end on a letter or digit, and choose a new name, since Terraform creates the bucket.

**Tomas:** It went through now. The response has `type` `external_storage`, `status.type` `pending_configuration` and a null `setup_template_version`.

**Mira:** That's how a fresh record looks. If we want a different name or region before any workspace uses the bucket, we delete the External Storage and register again.